# Questions and answers about Claude for Healthcare

These answers concern Anthropic's experimental Claude for Healthcare plugin in the GitHub repository `anthropics/healthcare`.

**Does the plugin offer anything to software engineers?**
Yes. The `fhir-developer` skill is listed for a general audience and covers development of APIs for FHIR, the health data exchange standard. Its topics are R4 resources, SMART authorization and endpoint patterns.

**Is there a skill for pharma users?**
The `clinical-trial-protocol` skill is listed for pharma. According to the plugin's README, it generates FDA/NIH-compliant clinical trial protocols, and the subject can be a device or a drug.

**Can it work across many documents at once?**
The `contracts` skill answers questions across a corpus of contract documents, and its answers come with verified citations. Its intended users are payers and providers.

**How do skills, agents and workflows differ?**
Each has its own directory. Skills, in `skills/`, are procedures Claude reads: steps, templates and domain reasoning. Agents, in `agents/`, are specialists that receive narrow judgments delegated by skills and workflows. Workflows, in `workflows/`, are pipeline jobs with the shape "fan out → verify → roll up," and they are run via `/workflows`.

**What decides when a new component is added?**
The README says that components land in the plugin as they pass internal evals.

**Which components were announced as next?**
The README named appeal letters, coding validation and denial-backlog triage as coming next. It listed them as planned additions and gave no dates for them.